# Worked example: continuing from a summary made by another process

A research agent written with the Anthropic Go SDK resumes a conversation that another process compacted. The saved history starts with a `compaction` block, the summary that replaces earlier messages, and its `tool_changes` removes `db_query`. The new process still passes `dbQueryTool` to its tool runner.

```go
runner := client.Beta.Messages.NewToolRunner([]anthropic.BetaTool{readFileTool, dbQueryTool}, anthropic.BetaToolRunnerParams{
	BetaMessageNewParams: anthropic.BetaMessageNewParams{
		Model:     anthropic.ModelClaudeSonnet5_6,
		MaxTokens: 1024,
		Betas: []anthropic.AnthropicBeta{
			anthropic.AnthropicBetaInlineTools2026_09_15,
			anthropic.AnthropicBetaCompact2026_09_04,
		},
		Messages: savedMessages,
	},
})
runner.RemoveTools(dbQueryTool)
```

**Step 1: the explicit removal.** The API honors the block's removal for the model, but the runner would not refuse `db_query` locally. The `RemoveTools` call closes that gap.

**Step 2: several edits on one message.** Suppose the loop calls `AddTools` for a search-index tool and then `RemoveTools(readFileTool)` while handling the same message. The two edits travel as a single system message, in that order, placed directly after the turn's tool results.

**Step 3: a paused turn.** If that message had stopped with `pause_turn`, the runner would send it back unchanged to let the API resume it. The edits would go one request later, since the API does not accept a tool change immediately after a paused turn. Edits also wait when a runner begins by resuming a stopped turn.

**Step 4: another compaction.** When the loop calls `CompactBeforeNextTurn` with edits pending, the compaction carries them. The exception is a compaction that comes after the final message.

**Step 5: the end of the run.** Any tool change made after the final message is never sent. To see where the run stands, call `runner.IsCompleted()` for completion, `runner.IterationCount()` for the number of iterations, `runner.LastMessage()` for the latest assistant message and `runner.Messages()` for a copy of the whole history.